A parking-garage operator's support bot sends traces from a Go service and also from the Claude API directly. Its monitoring proxy refuses big requests, so the developer must shrink the conversation text per span in both places.

Claude OpenTelemetry tracing caps the content of a Full content span (one step in a trace) at 0.75 MB by default. In the Anthropic SDK the setting is `traces.max_content_bytes`, with these language-specific names:

- Go: `option.WithOpenTelemetryTracesMaxContentBytes()`
- TypeScript, Java, PHP: `traces.maxContentBytes`
- C#: `Traces.MaxContentBytes`

For spans that the API exports, she uses the Claude Console while adding a destination. She sets **Span content** to **Full content**, then opens **Advanced** in the **Traces** section and fills in **Maximum content size in MB**.